**I already have an X display running in my sandbox. Will `x11vnc` do for the Computer Toolset Quickstart, or is there a catch?**

It works, with one catch. Anthropic's Computer Toolset Quickstart in anthropics/claude-quickstarts accepts `x11vnc` placed in front of an existing X display:

```bash
x11vnc -display :0 -nopw -localhost -forever
```

The catch is that `x11vnc` polls the screen. A screenshot taken right after an input can therefore show the screen as it was before that input. According to the README, the model (the quickstart runs `claude-sonnet-5-5` by default) then repeats the action or takes another screenshot. The server has no password, so keep `-localhost` in the command, and use a throwaway desktop rather than your own.